**Questions and Answers: Building Legal Tools with Claude at Anthropic**

*Do Anthropic's lawyers need to code to build with Claude?*
Mark Pike, Associate General Counsel, doesn't know how to code, according to Anthropic's December 2025 article on its legal team. He said that he partners with Claude on projects involving code, is not the one coding, and is "just very good at troubleshooting."

*What has Pike built that way?*
One example is the vintage payphone on his desk. It rings when someone taps a "legal challenge coin" against it. An AI bot answers, determines what the caller needs and directs them to the right attorney.

*How does Pike suggest choosing what to automate?*
He recommends starting from pain points instead of technology. In his words, "Don't start with 'what can AI do?' Start with 'what do we wish we didn't have to do?'" The questions he points lawyers toward concern the busiest work, what drains energy and what feels repetitive.

*What is a Skill?*
Skills are files of instructions, scripts and resources. Claude loads them dynamically when they are relevant to the task at hand, which turns expertise into a reusable workflow.

*How does the legal team use Skills?*
Pike and his colleagues write Skills that streamline the review of particular document types, ranging from NDAs to third-party vendor agreements. Pike also uses one for workflow consistency in marketing review. That skill contains the legal team's guidance, which helps Claude identify issues and coach marketers on fixing them before they submit content to legal.